The `audiences` field names the values allowed in a token's `aud` claim, and every `auth.issuers` entry (one OpenID Connect issuer for single sign-on) on a self-hosted Claude Managed Agents server must include it. Adding an application's client ID to the field admits the tokens that this application already holds. That choice carries a risk: the server accepts such a token from whoever has it. List the client ID only when the application's tokens go nowhere else.